**Q: I'm new to the Claude API and saw `betas=["task-budgets-2026-03-13"]` in a Python example. What is that line for?**

That line sends a beta header. Beta headers let you use experimental features and new model capabilities that have not yet become part of the standard API. The value in your example, `task-budgets-2026-03-13`, is the header for task budgets, a beta feature of the Messages API that gives Claude an advisory token allowance covering thinking, tool calls, tool results and output across an agentic loop. The Python SDK takes the header through the `betas` argument of a call such as `client.beta.messages.stream(...)`. Include it in requests that set `output_config.task_budget`, since task budgets require it.